Fatima, a site reliability engineer, has a production deployment skill in Claude Code. She wants it available when she types its name, but she doesn't want Claude deciding by itself that it's time to deploy. She has been moving the folder out of the project between releases.

The skill can stay where it is. For a personal or project skill, adding `disable-model-invocation: true` to the frontmatter at the top of `SKILL.md` stops Claude from invoking it on its own:

```yaml
---
name: deploy
description: Deploy the application to production
disable-model-invocation: true
---
```

She still runs it directly with `/deploy`.

If Fatima would rather not edit the file, perhaps because teammates share it, she can set the skill to `"user-invocable-only"` in the `skillOverrides` setting. The entry for this skill is `"deploy": "user-invocable-only"`.